One TypeScript backend serves both the staging and live versions of a meditation app, and the team wants each log entry to show which Anthropic workspace and organization answered the call. The parsed message has no field they can find for it.

That information is in the Claude API's response headers, `anthropic-workspace-id` and `anthropic-organization-id`. Headers like these are read through the SDK's raw-response accessor, which in TypeScript is `.withResponse()`. The equivalents elsewhere are `with_raw_response` in Python, `.with_response()` in Rust, `.withRawResponse()` in Java, `WithRawResponse` in C#, `option.WithResponseInto()` in Go and `->raw` in PHP.

Ruby is the one exception: its SDK reads response headers through middleware. The meditation team adds `.withResponse()` to its calls and copies both header values into the log.